`managed_agents/example_data/sre/runbooks/oom.md` is a file in Anthropic's claude-cookbooks GitHub repository. It is a sample runbook titled "Runbook: OOMKilled / OutOfMemoryError", supplied as example SRE (site reliability engineering) data for the Claude Managed Agents cookbooks. Claude Managed Agents is Anthropic's hosted runtime for stateful, tool-using agents. The runbook deals with out-of-memory (OOM) incidents in Kubernetes and has three parts: a symptom description, four numbered triage steps, and a fix that goes through a pull request against the infrastructure repository.